**Three random strings for one login. Why not just `state`?**

*Experienced with OAuth, new to Sign in with Claude (beta).*

Each value is used at a different step of the five-step flow:

| Value | Where it's used |
|---|---|
| `state` | Checked when the callback arrives (Step 2) |
| PKCE code verifier | Sent with the code in the exchange for an ID token (Step 3) |
| `nonce` | Checked while validating the ID token (Step 4) |

Your back end generates all three on every click of the sign-in button, as new random values for that sign-in alone, and stores them with the user's browser session. PKCE means Proof Key for Code Exchange. In Step 1, the authorization URL carries `state`, `nonce`, and the verifier's `S256` hash, but never the verifier.